Several Google Drive documents can be given to Claude in a single chat for fuller context, as long as the files fit within that conversation's context window. Each is chosen by searching recently accessed documents or by pasting its URL, and Claude processes the document once the message is sent. The path begins at the plus sign in the chat interface, where the option to select is "Add from Google Drive."